**Q: New to this plugin. What numbers can the report-builder skill get out of MYOB?**

In Anthropic's Small Business plugin, the report-builder skill treats MYOB as a read-only ledger with the same profit-and-loss (P&L) and receivables shape as QuickBooks. It maps five metric families:

- Revenue, expenses and net profit come from the P&L, with a monthly or quarterly breakdown and a prior-year comparison.
- Accounts receivable aging by customer comes from outstanding customer balances, with at-risk flags.
- Accounts payable comes from outstanding payables.
- Sales totals come from sales invoice totals.
- Payment terms come from the standard payment terms.

Cash on hand is not among them, because MYOB gives no bank or cash balances.